Five common workflows are offered as starting points to a researcher finishing orientation in Anthropic's bio-research plugin. They are literature review, sequencing analysis ("Run QC on my single-cell data" or "Set up an RNA-seq pipeline"), drug discovery ("Find drug targets for [disease]", or a search for compounds targeting a protein), data standardization ("Convert my instrument data to Allotrope format") and research strategy ("Help me evaluate a new project idea"). Claude is instructed to ask about the day's work, await the answer and direct the user to suitable tools and skills. These directions form the final step of the `start` skill.